`commonroom_list_objects` is the tool that the Common Room plugin's contact-research skill uses to locate a person, by querying the Contact object. The filter depends on what the user supplies:

- Email address: `memberEmail` `eq` the full address, the most reliable option.
- Name and company: `fullName` `like` the name, plus `companyWebsite` `eq` the company's domain.
- Name only: `fullName` `like` the name.

When a name alone matches several people, the skill has Claude show a brief list and ask which person the user means.